**Continue with Claude: diagnosing an absent dialog box in order**

**Continue with Claude** is offered in a dialog box to people who add your connector in Claude, as part of a beta feature. When it's missing, start by confirming that Anthropic has turned it on. If that happened less than 2 hours ago, wait and try again. Remaining causes fall into three groups: the person's account (such as a Claude Enterprise organization), the connector (such as a form shown before connecting), and where the person connects (such as Claude for iOS).